A graduate student keeps losing track of chat messages from his advisor that he meant to answer later, so he is coding a small tool that sets a nudge on a message, shows the pending nudges, and clears them. Zoom Team Chat calls these reminders. The `granular-scopes.md` file in the Zoom plugin, published in Anthropic's knowledge-work-plugins repository, pairs each reminder endpoint with one granular OAuth scope:

- Create a reminder message: `team_chat:write:reminder`
- List reminders: `team_chat:read:list_reminders`
- Delete a reminder for a message: `team_chat:delete:reminder`

Unlike many Team Chat endpoints, which list both a plain scope and one ending in `:admin`, the three reminder endpoints list only the plain form. His tool performs all three actions, so it requests exactly these three scopes. The list scope is plural, `list_reminders`, while the other two use `reminder`.